Priya, an analyst at a private equity firm, has an offering memorandum for a hotel portfolio and wonders which operating figures her investment committee will expect beyond revenue and EBITDA. The datapack-builder skill answers that question. It belongs to the investment-banking plugin in Anthropic's financial-services GitHub repository, and it turns financial data from memorandums, SEC filings and other sources into Excel workbooks for committee review.

The skill adapts its metrics to the industry. For real estate and hospitality companies it lists these key metrics to capture:

- Properties, rooms and square footage
- Occupancy rates
- ADR (Average Daily Rate)
- RevPAR (Revenue per Available Room)
- NOI (Net Operating Income)
- Cap rates
- FF&E reserve

Priya can read the memorandum against this list and check that the finished data pack holds each of the seven items for her hotels.